**Q: Our computer-use captures 400 on Claude Fable 5.2 through the Claude API before I learn anything about thinking mismatches. What now?**

Check whether they include a `computer_20251124` tool. Off Amazon Bedrock, Claude Fable 5.2 returns a 400 for that tool. It also returns a 400 for any advisor other than `claude-fable-5-2` or `claude-mythos-5-2`. A captured request can't be converted around either one, unlike a setting such as a non-default `temperature`. To count preserved-thinking breaks for this traffic (cases where an edit to earlier content invalidates a replayed `thinking` block), measure it on the model it runs on today. That works only if the current model runs the preserved-thinking check.